"Can we block a chat whenever Claude starts thinking about discount codes?" asks a product manager at an online eyewear store. The engineer would build the rule in the store's AI security server, which gives allow or deny verdicts for Inference hooks, a feature limited to Claude Enterprise organizations.

That rule can't be written as asked. The transcript sent to the server never includes Claude's hidden reasoning, and it also leaves out system prompts and tool definitions, so none of the three can be inspected.

In a prompt frame, the request sent before inference starts, `messages` contains the conversation up to the current model call: message text, tool calls and their results, text extracted from attachments, and prior turns. A workable rule searches those parts. It could match a discount code that an employee typed, one that appears in an attached price sheet's extracted text, or one that a tool returned.